Priya builds budget forecasts in Excel. Her company connects the Claude add-in to Amazon Bedrock. One morning she picks a different model from the menu, asks for help with a formula, and gets a refusal that mentions retention.

The message in the Claude for M365 Office add-ins reads "This model requires a data retention setting". It means the cloud provider refused the selected model because of how the company's account is configured for data retention. Each provider has its own name for the setting. Amazon Bedrock calls it the data retention mode, and Google Cloud Vertex AI calls it data sharing.

Priya has two ways forward. She can open the model menu and choose another model, or the company can change the setting with the provider. Since her account is on Bedrock, the data retention mode is the setting to ask her administrator about.